API-enforced constraints, in the Anthropic PHP SDK, are the `#[Constrained]` attribute arguments that are sent in the structured output schema, the JSON schema that shapes Claude's response. There are five: `description`, `format`, `const`, `itemClass` and `minItems`, the last for the values 0 or 1 only. They differ from SDK-validated constraints such as `minimum`, which the SDK removes from the sent schema. The `format` below is API-enforced:

```php
#[Constrained(format: 'email')]
public string $email;
```